One folder in a community-radio network's Amazon S3 bucket only ever grows. The developer who owns the bucket, which the network's Claude workspace writes to, wonders whether a cleanup job has silently crashed.

Nothing has crashed. The folder is `slab-manifest/`, a prefix in customer-owned storage for Enterprise Frontier Safeguards (EFS), a beta feature of Claude Platform. Anthropic's software never deletes objects under it, and none of the lifecycle rules in the setup files deletes them either. Steady buildup is the expected behavior.

The developer should leave these objects alone for as long as a workspace uses the bucket. Adding a lifecycle rule to expire them is no fix, because that makes the bucket fail **Test setup** and Anthropic's daily check. If the network can't keep them, it should contact its Anthropic account team, unless it is deleting the storage destination.